**Q: I've sat through plenty of slide-only talks. My understanding is that the Microsoft Foundry tool integrations webinar actually builds one Claude agent that chains several tools together. Is that accurate?**

That's accurate. "Claude in Microsoft Foundry: Tool Integrations in Practice," an on-demand webinar about Claude in Microsoft Foundry hosted on Azure, includes a build of an agent that does five things. It uses tool search to pick the right tool. It searches the web. It pulls in a document. It calls an external tool through the MCP connector. And it returns a result shaped with structured outputs. The build fits the session's approach of constructing workflows from scratch.